**Writing a runbook step called "remove finished session" for Claude Managed Agents. What preconditions should it list?**

List two, and require both before `sessions.delete()` or `sessions.archive()`:

1. `sessions.retrieve()` reports a `status` other than `running`. The event stream announces `session.status_idle` slightly before the queryable status changes, so that event alone doesn't satisfy this check.
2. No workflow run is still open. While one is open, either call might return a 400 even when the session is `idle`.

The second precondition also protects work in progress: an archive that succeeds while a run is open ends that run. If the check finds open runs, the runbook should have the operator ask the agent to stop them or wait for each one to end.